No SDK and no command-line tool are needed to work with a self-hosted Claude Managed Agents server. Pointing a browser at the server's API address brings up a webpage for creating agents and running sessions, along with managing four other kinds of resources: skills, memory stores, credential vaults, and environments. That webpage is the server's console.